Aisha is a freelance developer helping a bakery chain tidy up its Claude API keys. Before writing any real code she wants a single terminal command that shows how to authenticate and what shape the request takes.

Update API Key, the beta Claude API endpoint for editing an organization's existing key, has a reference curl call she can start from:

```bash
curl https://api.anthropic.com/v1/organizations/api_keys/$API_KEY_ID \
    -H 'Content-Type: application/json' \
    -H 'anthropic-version: 2026-10-21' \
    -H "Authorization: Bearer $ANTHROPIC_API_KEY" \
    -d '{}'
```

Two shell variables appear. `$API_KEY_ID` is the ID of the key being updated and goes in the URL. `$ANTHROPIC_API_KEY` authenticates the call through the `Authorization: Bearer` header. The body is JSON, here an empty object; Aisha fills it with the optional `name` or `status` parameter when she wants to change one.